Renaming or moving a skill can leave stale route links behind, and that is the moment to remove them. Each major SDK/API update cycle is the trigger for refreshing compatibility notes, while `.env` key references belong in one central place, the environment variable reference docs. These cleanup and upgrade practices make up step 5 of the General Skill 5-Minute Preflight Runbook in the partner-built Zoom plugin for Claude, hosted in the anthropics/knowledge-work-plugins GitHub repository.